**Q: I've searched the `/metrics` output of our Claude Code self-hosted runners for queue depth and found nothing. We keep a fixed fleet. Did I miss a flag?**

You didn't miss one: the runners don't export a queue-depth series. In a Claude Code self-hosted environment (public beta, Team and Enterprise plans), the Prometheus series for queue depth is `claude_code_self_hosted_orchestrator_pool_pending_sessions`, and it comes from the on-demand orchestrator, the optional process that starts runners as sessions queue. A fixed fleet without that orchestrator doesn't have it.

To check backlog on a fixed fleet, open the **Cloud environments** admin page at https://claude.ai/admin-settings/cloud-environments and look at the environment's **Activity** tab.